**Claude Code refusing Foundry requests before or after a console sign-in**

Refused Microsoft Foundry requests can trace to managed settings that hold `ANTHROPIC_FOUNDRY_API_KEY` or `ANTHROPIC_FOUNDRY_AUTH_TOKEN` with no `ANTHROPIC_FOUNDRY_BASE_URL`. Refusals before anyone signs in point to a missing resource: outside Claude Desktop's sessions, they begin once your organization's ID is in `forceLoginOrgUUID` or `allowedAdminConsoleOrgUUIDs` on the computer. Refusals after a sign-in point to a mismatch, where Microsoft Foundry is the Enterprise Admin Console's provider and the managed resource differs from the one on the **Connection** page. Both are fixed by setting `ANTHROPIC_FOUNDRY_RESOURCE` beside the key, matching the console's resource when the provider is Foundry.